**Q: Pre-configuring Claude for a public Slack channel is Enterprise-only, right?**

No, Team accounts are included too. Anthropic's Claude changelog entry of Oct 20, 2026, which introduced setting up Claude for a public Slack channel before it joins, lists two account types: Team and Enterprise. The same entry gives Slack as the surface where the feature applies and names "IT and admins" as the department it is meant for, which fits the fact that the setup happens in Claude Tag's admin settings. It was announced with a Beta label.